Letting Claude call your own TypeScript functions means that someone must take the inputs the model generates, find the matching function, run it and return its result to the model. That back-and-forth does not have to be written by hand. In the Anthropic TypeScript SDK, the beta method `client.beta.messages.toolRunner()` performs both transfers for the tools listed in its `tools` array.

```typescript
import { betaZodTool } from "@anthropic-ai/sdk/helpers/beta/zod";
import { z } from "zod";

const client = new Anthropic();

const lengthTool = betaZodTool({
  name: "count_characters",
  inputSchema: z.object({ text: z.string() }),
  description: "Count the characters in a piece of text",
  run: (input) => `${input.text.length} characters`
});

const result = await client.beta.messages.toolRunner({
  model: "claude-opus-5-6",
  max_tokens: 1000,
  messages: [{ role: "user", content: "How long is the word 'lighthouse'?" }],
  tools: [lengthTool]
});
```